**The discovery document of Claude apps gateway**

`/.well-known/oauth-authorization-server` serves the discovery document of Claude apps gateway, the self-hosted SSO gateway for Claude Code. Fetching it is the first check on a new deployment, and it confirms that the gateway is up, the config is valid, and all boot checks passed.

```bash
curl -s https://claude-gateway.internal.example.com/.well-known/oauth-authorization-server | jq
```

```json
{
  "issuer": "https://claude-gateway.internal.example.com",
  "device_authorization_endpoint": "…/oauth/device_authorization",
  "token_endpoint": "…/oauth/token",
  "grant_types_supported": ["urn:ietf:params:oauth:grant-type:device_code", "refresh_token"]
}
```

The response also includes fields such as `response_types_supported` and `scopes_supported`. If the request fails, boot didn't complete, so check stderr.